A hiking trip planner written in Rust answers the first question well, but "How long would that take with kids?" gets a puzzled reply. Each question is being sent as a brand-new request with no history.

Anthropic's Rust SDK (in beta) continues a conversation with `add_message` on the request params. Append the message that Claude returned, then the user's next turn, and send the params again:

```rust
let message = client.messages().create(&params).await?;

let params = params
    .add_message(message)
    .add_message(MessageParam::user("How long would that take with kids?"));
let message = client.messages().create(&params).await?;
```

Look at the reply before appending it. Three kinds should stay out of the history: a reply that is empty, one that was refused, and one that was cut off in a tool call.